**Identical Claude prompts sent from different workspaces**

Suppose two teams in one organization send the same system prompt to Claude from separate workspaces. On some platforms they will not share a cache entry, because those platforms isolate prompt caches by workspace. Between different organizations the separation always holds, even when the prompts match exactly. Within the permitted scope, access requires an identical prompt, and the mechanism enforcing this in Claude prompt caching is the cache key: a cryptographic hash computed over the prompt up to the cache control point set by `cache_control`.